**The happy path of my Claude connector's upload works. Which bad requests should I throw at the server?**

With the experimental MCP files extension (`io.modelcontextprotocol/files`), your MCP server must refuse these calls without running the tool. Start each check with a new first call, the one that returns `requestState` and the upload URL.

- A changed argument, another user, or an altered `requestState` gets `-32602`. Test the last one by changing a letter in the middle, or 10 places from either end.
- A call with no token, or a made-up token, gets `401`.
- No upload, or uploaded bytes of another size, gets `isError: true`.
- A first call whose capability declaration has no `upload` gets `-32021`.